**Troubleshooting: Create Service Account fails (Claude API)**

This entry covers `POST /v1/organizations/service_accounts`, the call that creates a service account, a non-human identity targeted by workload identity federation rules.

**The request was authenticated with an Admin API key.** That credential type is not accepted here. Switch to an OAuth access token that has the `org:admin` scope. There are two ways to get one: run `ant auth login --scope org:admin`, or rely on a workload identity federation rule.

**The response is HTTP 409.** Another service account in the organization already uses that `name`. Names are unique per organization, so choose a different one. While renaming, confirm that the value contains only lowercase letters, digits and hyphens, and that its length is 1 to 255 characters.

**Creating an `admin` account does not work.** Look at `organization_role` in the body. It accepts `"developer"`, which applies when the field is omitted, or `"admin"`. An `admin`-role service account may need to be created with an interactive credential, meaning a user OAuth token or a Console session. If an automated job sent the request, try again with one of those credentials.

**The response is HTTP 403.** Read `error.details.error_code` in the response body. The endpoint has one error code of its own, `sandbox_egress_restricted`, which arrives with status 403 as the value of that field.

**Some other error came back.** Like any Claude API method, this one can also return the general HTTP errors, so a failure is not always one of the cases above.